An internal dashboard at a bike-share company shows how the model decided to route each maintenance report, in a panel titled "Why this team?" After a switch to Claude Haiku 5.5 the routing still works, but the panel is blank. The developer suspects that the model has stopped reasoning.

That is not the cause. Adaptive thinking is on by default on Claude Haiku 5.5, but the model omits the thinking text from its responses by default. Whether the model thinks and whether the text comes back are separate matters.

To fill the panel, the developer sets `display: "summarized"`. With that setting, Claude Haiku 5.5 returns summaries of its thinking, which the dashboard can show beside each routing decision. Without it, the thinking text stays omitted and the panel has nothing to display.